**Downloading the program that converts your chats…**

**Downloading the program that converts your chats…** is a status line in the import wizard of Claude Desktop on third-party (3P), the mode that works with an organization's own inference provider. It means you clicked **Import** on a computer that lacks the needed version of the Claude CLI binary, the helper program that runs claude.ai imports. Claude Desktop 4.23118.0 or later tries to download that version first and shows this text while you wait.